A build-pipeline assistant logs the same 400 error in two conversations on the Claude Messages API: `only when the call's tool is a custom tool that the request defines`. In one, the backend answered a slow shell command with "still going". In the other, a `deploy_preview` tool had been trimmed from the request.

A call with a running result (`status: "running"`) needs its tool defined as a custom tool while that result is in `messages`. The fix follows from the call's tool.

The shell command went through the bash tool, which isn't a custom tool. Its calls can't be async, and neither can the wait tool's. Replace the call's results in `messages` with one final result, sent once the tool has finished.

`deploy_preview` is a custom tool whose definition was removed. Put the definition back and keep it in every later request, even after the call has ended.